**MCP App**

An MCP App is interactive UI that an MCP (Model Context Protocol) server renders inside a Claude conversation. An interactive chart and an interactive map are typical examples. The developer's own MCP server supplies the interface, and the person chatting with Claude sees and uses it within the conversation itself. Even a small view counts, such as one that draws the result of a dice roll and offers a button to roll again.